YAML doesn't treat a bare `true` or a bare `0042` as text, and a self-hosted Claude Managed Agents server won't start when a fixed header value has that problem. The rule that avoids it is to quote every fixed value, writing `"true"` and `"0042"`. It governs the map of header names to values that the server adds to all of its model calls. That map is empty unless you define it, has no environment variable, and lives in the settings file under `inference.headers`.